**How much does the key on a polling worker cover? One queue, or the whole server?**

One environment. In self-hosted Claude Managed Agents, workers are the programs that poll your server for work and run the agent's shell and file tools in your sandboxes, either as an `ant beta:worker` command or as an SDK worker. The credential that they hold is the environment key. It authenticates the work queue of a single environment and the sessions of that environment. The admin CLI, `cma-server-admin`, creates environments and their environment keys. Workers have no need for the inference credential, which authenticates model calls: the server makes those calls and holds that credential.